**`GET /v1/compliance/transparency_log/keys` as a refresh step for stored keys**

For a verifier that stores public keys on its own side, `GET /v1/compliance/transparency_log/keys` is the refresh call. The Access Transparency transparency log (beta, served through the Compliance API) publishes signed checkpoints, and each checkpoint signature begins with a 4-byte selector called `key_hash`. When a checkpoint arrives with a `key_hash` that the stored set lacks, the verifier must call the endpoint again. A verifier that stores nothing has a simpler routine: it downloads the key set at the start of every run.